`claude plugin eval` is a command that tests a plugin by running the plugin's eval suite, its set of evaluation cases, against Claude Code. The results it returns are scored and reproducible, and they come in two forms: JSON and an HTML report. The claude.com changelog announced the command as a CLI feature for plugins.

```
claude plugin eval
```